**Q: Our MCP server's tools come and go, and that never bothered Claude Opus 5.5. We don't touch `tools` ourselves, so Claude Fable 5.2 should be fine too?**

Not necessarily. The prefix check returns a 400 error when thinking blocks are sent back after a mid-conversation edit, and what counts as an edit differs here. For Claude Fable 5.2 thinking blocks, an MCP connector tool list that changes between requests is an edit. For blocks from Claude Opus 5.5 or Claude Fable 5.1, it isn't. A test on your current model therefore can't reveal this case. If you use the MCP connector without pinning a server's tool list, run the prefix check failure test against `claude-fable-5-2` as well as against the model you use now.